`video-capturing-change` and `video-active-change` are two video events in the Zoom Video SDK for Web. `video-capturing-change` concerns local video capture and reports a `state` of `'Started'`, `'Stopped'` or `'Failed'`. `video-active-change` fires when video becomes active or inactive, and its payload pairs a `state` of type `VideoActiveState` with a numeric `userId`.

```typescript
client.on('video-capturing-change', (payload: {
  state: 'Started' | 'Stopped' | 'Failed';
}) => {});

client.on('video-active-change', (payload: {
  state: VideoActiveState;
  userId: number;
}) => {});
```